**My Zoom Rivet handlers and API calls are written. I believe the path I need to expose to Zoom is `/zoom/events`. Is that the one?**

That is the path given by the `rivet-sdk` skill in the partner-built Zoom plugin for Claude. In its lifecycle pattern for Zoom Rivet, the Node.js framework for Zoom integrations, step five follows handler registration and API implementation. At that step the server starts its receiver or receivers and exposes its webhook endpoint or endpoints, `/zoom/events`, to Zoom. The skill allows for more than one receiver and more than one endpoint, so a server may have several to start and expose.